Any process that can reach the proxy of a Claude Enterprise MCP tunnel can reach the MCP servers behind it, because the proxy doesn't check who is calling. Network access to both the proxy and the servers must be restricted by the organization. Every MCP server should also demand OAuth sign-in and offer only the tools needed for its purpose. The shared responsibility model lists all three as the organization's tasks.